**Q: Has Anthropic shown an AI finding serious bugs in things like browsers or operating systems? Which model did it?**

Yes, though the model wasn't a public one. In an article dated October 27, 2026, titled "Discovering and exploiting vulnerabilities in critical, real-world software with Claude," Anthropic reported that over the previous few months it had used an unreleased, internal research model for this work. The model found critical vulnerabilities in some of the world's most widely used software, such as browsers and operating systems. The article shared details of five attack chains. According to Anthropic, those chains led to remote code execution and other critical impacts with little to no user interaction.